**Glossary: tools of defensive operations in Anthropic's Zero Trust for AI agents guide**

Four terms appear in the guide's chapter "Defensive operations at the speed of autonomous threats." Two concern responding to attacks, and two concern knowing what a team can detect.

**SOAR.** The letters stand for Security Orchestration, Automation, and Response. With a SOAR platform, a security team can tie separate security tools together and coordinate them, hand repetitive tasks to automation, and streamline its workflows for incident and threat response.

**Agentic SOAR.** Anthropic's guide gives this name to the next generation of SOAR. What it adds is adaptive capability for responding to novel situations. The guide says this brings flexibility beyond existing playbooks, along with the adaptability to address malicious AI-driven attacks directly within seconds.

**MITRE ATT&CK.** This is a standard vocabulary of attacker techniques, and most detection tools already use it. The guide recommends mapping detection coverage against it, reasoning that a team gains more from knowing which techniques it can and cannot detect than from a general goal to "improve detection."

**Atomic Red Team.** An open-source library, it contains small, safe tests, mapped to ATT&CK techniques. The guide suggests running a handful and checking which ones existing logging actually detected. It puts the effort at one afternoon and the result as a concrete coverage map.